**Decision Guide: Choosing an OG Ads Manager Component**

The OG Ads Manager plugin in the Claude marketplace lists six included components, all of which work with Opus Growth. Two are named for ad platforms, `apple-ads` and `chatgpt-ads`. This guide covers the remaining four: `ai-server`, `analytics-search`, `business-profile` and `client-reporting`.

**If the task concerns a website**, the match is `ai-server`, which covers sites hosted on Opus Growth AI Server. It handles building, editing and publishing on the user's own hosting server, deploying a zip, and rebuilding Next.js or Vite sites. Redirects, blocked paths and headers also fall under it.

**For questions about traffic or organic search**, look to `analytics-search`, the component for Google Analytics 4 and Google Search Console. Its subjects include traffic and key events by channel, source and landing page, along with organic queries and pages, index status and sitemaps.

**When the work involves a Google Maps listing**, `business-profile` applies, since it covers Google Business Profile. Locations, details, hours, categories and services are in its scope. So are photos and videos, posts, reviews and replies, verification and performance insights.

**Where the goal is a marketing report**, the component is `client-reporting`. Among its outputs are a designed PDF across all connected platforms and a live Looker Studio (Data Studio) dashboard. It also produces a shareable white-label Google Ads page and agency roll-ups.